A rate of 921600 baud is ruled out for flashing M5Stack boards in Anthropic's cwc-makers plugin. According to the plugin's onboarding skill, the CH9102 USB-UART bridge loses sync on `erase_flash` at that speed, so bridge boards flash at 460800. On native-USB ESP32-S3 boards, the stub-baud-bump path causes "Lost connection" mid-flash, and the skill calls 115200 with `--no-stub` counterintuitively faster end-to-end because it never fails. These are the settings applied to `esptool write_flash 0x0 <image>` by `flash.py` in the m5-onboard skill.